Some IP assets are handled by a local agent, and others lack a field needed to compute a deadline. Anthropic's ip-legal plugin (claude-for-legal repository) lists both kinds separately. For the first, the user is told to confirm directly with the agent, or to record one through `--update` when none is on file. For the second, the missing field is named and the user is sent to the IP management system, USPTO TSDR or the relevant registry before trusting the report. These are the 🌐 AGENT-MANAGED and ❓ UNKNOWN groups of `/ip-legal:portfolio --report`.